**`tunnel.connectTokenSecret` or `tunnel.tokenVersion`: which one do I change?**

*Helm install of a Claude Enterprise MCP tunnel, deploying a new connect token after a leak.*

Ask who puts the token into Kubernetes.

If you store it yourself, create a new Secret holding the replacement token and set `tunnel.connectTokenSecret` to the new name. The old Secret contains the leaked token, so never point back to it.

If a secrets tool writes the token, the existing Secret stays. Have the tool write the new token, then change `tunnel.tokenVersion` to any new value so that the pods restart.

Either way, apply the change and wait until no old pod is left and each new pod is Ready, which on Helm means connected.